**The `credentials` skill: console steps**

`credentials` is the second of the three skills in the OneSignal plugin for Claude Code. It walks the user through the console steps for five areas: Apple APNs keys, Firebase Cloud Messaging, web push, email DNS records and SMS senders. After that guidance, the skill uploads the keys that it is able to upload on the user's behalf.